**Client certificate rotation on the Claude apps gateway**

Rotation replaces the key and certificate used for `private_key_jwt` authentication (Claude Code v2.1.284 or later on the gateway server). The gateway reads both once at boot, so a changed file takes effect only after a restart. Follow this order so that no token request presents a certificate the identity provider (IdP) doesn't have:

1. Upload the new certificate to the IdP alongside the old one.
2. Replace the key and certificate files that `gateway.yaml` loads, then restart. A rolling restart works for several replicas.
3. After every replica has restarted, remove the old certificate from the IdP.